**Things feel slow in our self-hosted Claude Managed Agents environment. Is there an API to check whether work is piling up, and how does it authenticate?**

Yes. The WorkQueueStats operation reports the depth, pending items and workers of a self-hosted environment's work queue, and it uses `x-api-key` authentication:

```http
GET /v1/environments/{environment_id}/work/stats
x-api-key: <your key>
anthropic-version: 2026-10-21
anthropic-beta: managed-agents-2026-04-01
```

Comparing the depth and pending figures with the workers figure helps show whether work is backing up. The endpoint is for self-hosted environments, meaning those whose `config` is `{"type": "self_hosted"}`. In the Python and TypeScript SDKs the method is `client.beta.environments.work.stats`. Claude Managed Agents is a beta feature, which is why the `anthropic-beta` header appears in the request.